Entries of type `model_binding_mismatch` appear on an older Claude model's turns when a conversation reaches it carrying `thinking` blocks that it cannot read. They come from the model check, in which the Claude API asks whether the current model reads blocks from the model that produced them. Count these entries as reasoning lost by routing, by conversations and turns affected, and report them beside the prefix breaks rather than among them. Editing the history is not the remedy. The remedy is a decision about which model handles those turns.